**Is it legal to put a text block at the end of my tool-results message? I assumed order only mattered for what comes first.**

Not while a server tool is waiting. On the Claude Messages API, a mixed `tool_use` response holds a call to a client tool (one your code runs) plus a server tool call that hasn't run yet. Any content after your `tool_result` blocks ends Claude's turn while that server call is pending, so the request fails with a 400 `invalid_request_error`.

For web search, the message includes ``was found without a corresponding `web_search_tool_result` block``; other server tools put different names there. With programmatic tool calling, where code in the `code_execution` tool makes the calls, the message includes `only tool_result blocks are allowed`. Send `tool_result` blocks alone.